For every clue that a crossword-building tool gets from Claude, its author wants one log line with three items: how many requests are left, an identifier for the request, and an identifier for the reply. She assumes the HTTP details and the reply will take separate calls.

A single call through `WithRawResponse` in the Anthropic C# SDK supplies all three. Headers come from `TryGetHeaderValues`, the request id sits on `RequestID`, and awaiting `Deserialize()` gives the normal `Message`, whose `ID` can then be read.

```csharp
using var response = await client.WithRawResponse.Messages.Create(new MessageCreateParams
{
    Model = "claude-opus-5-6",
    MaxTokens = 1024,
    Messages = [new UserMessageParam { Content = "Write a crossword clue for LANTERN." }],
});

if (response.TryGetHeaderValues("anthropic-ratelimit-requests-remaining", out var values))
{
    Console.WriteLine(string.Join(", ", values));
}
Console.WriteLine(response.RequestID);

Message message = await response.Deserialize();
Console.WriteLine(message.ID);
```

In this code, `client` is an `AnthropicClient` talking to the Claude API.